Picture a ninth grader with a speech in one hand and a letter in the other, reading a worksheet prompt that asks who wrote "this source." A tutor who has watched students stall on prompts like that wants questions written more clearly. Anthropic's `k12-lesson-plan-creation` skill, part of the anthropics/k12-teacher-skills repository, makes clarity here a rule for social studies lessons. Every guided analysis question must name its target: "Source A", "Source B", or "both sources". The skill's reason is that a student with two sources in hand can't act on "this source". A lesson has 2–3 such questions, registered in the `shared` object of `lesson.json` as `shared.q1` to `shared.q3`, each in this form:

```
{student: <question>}
```

A question about the speech alone would say "Source A" if the speech is registered first, and a comparison question would say "both sources".